PHP 8.1.0 is the lowest version on which Anthropic's PHP library for the Claude API is meant to run, and any later version also satisfies the requirement. A team whose server still runs PHP 8.0 or PHP 7 falls below that minimum and would need to upgrade first. The library in question is the Anthropic SDK for PHP, which Composer installs under the name `anthropic-ai/sdk`.